The person in charge of a firm's brand standards wants automatically generated decks to look like the ones its staff make by hand. The pptx-author skill in Anthropic's financial-services repository, used when a managed agent builds a .pptx file with no Office app open, handles this through a folder. Claude is told to use the firm template when one is mounted at `./templates/`, and to use default layouts otherwise. The skill's `python-pptx` example shows both cases:

```python
prs = Presentation("./templates/firm-template.pptx")  # if a template is provided
# or: prs = Presentation()
```

To get the firm's look, she has the template mounted at `./templates/` for the session. If nothing is mounted there, the deck is still built, on default layouts.